**Client-side tools: who runs the code**

Client-side tools split the work between Claude and the developer: Claude requests a tool call, and Python functions written by the developer execute it. The Claude Cookbook customer service agent recipe (April 3, 2024, Claude API) fills those functions with hard-coded synthetic data, as below. In a real deployment they would connect to the actual customer database and order management system.

```python
def get_customer_info(customer_id):
    # Simulated customer data
    customers = {
        "C1": {"name": "John Doe", "email": "john@example.com", "phone": "123-456-7890"},
        "C2": {"name": "Jane Smith", "email": "jane@example.com", "phone": "987-654-3210"},
    }
    return customers.get(customer_id, "Customer not found")
```